**What "Bundle" means in Claude Tag**

"Bundle" is Claude Tag's term for access grouped under a name, with connectors and repositories as examples of what it holds. Bundles get attached to places in Slack, and the Claude Tag API (beta, Claude Enterprise organizations only) shows which channels and workspaces each one is attached to. Attachments to anything else, such as the organization's Slack defaults, don't appear there and have to be checked in claude.ai.